**How do I ask the chat projects analytics endpoint for one specific day?**

Pass the `date` query parameter to the Claude API's Get Chat Project Usage endpoint (`GET /v1/organizations/analytics/apps/chat/projects`), which is open to Claude Enterprise organizations using a key with the `read:analytics` scope. The value is a UTC date in YYYY-MM-DD format, and it cannot be earlier than 2026-01-01.

```bash
curl "https://api.anthropic.com/v1/organizations/analytics/apps/chat/projects?date=2026-03-02" \
    -H 'anthropic-version: 2026-10-21' \
    -H "Authorization: Bearer $ANTHROPIC_API_KEY"
```

`date` picks a single day of project activity. The endpoint also has `starting_date`, which begins a date range, and a request uses one or the other. Don't send `date` and `starting_date` together.